Products built on the text editor tool put Claude in direct contact with a code base, since the tool lets Claude view and modify text files over the Messages API. One such product is a debugging assistant, in which Claude helps diagnose issues in code and fix them. Another is a code review system, in which Claude reviews the code and makes improvements to it. The application runs the tool in its own environment.